The Compliance API for Claude Enterprise does not reference seat types. Seat types are the labels assigned to users' seats, formerly Standard or Premium and, after Anthropic's migration, Claude Enterprise. When an organization's seats flip to the usage-based Claude Enterprise seat, Compliance API access is not affected, and the API keys that the organization already has go on functioning.